**Document lifecycle events for Claude projects in the Compliance API**

The Compliance API lists an organization's compliance activities at `GET /v1/compliance/activities`. Each activity has a `type` string, and the response schema gives each type an object name. Four types follow a Claude project document from arrival to removal.

A document enters a project through an upload, which the feed records as `claude_project_document_uploaded` (object `ClaudeProjectDocumentUploaded`). Two tagged IDs are always present: `claude_project_document_id` for the document and `claude_project_id` for the project that received it. Three optional fields can add detail, namely `inference_hooks_not_checked_reason`, `purview_sensitivity_labels` and `filename`.

When someone views the document, the feed records `claude_project_document_viewed` (`ClaudeProjectDocumentViewed`). This record also requires `claude_project_document_id` and `claude_project_id`, and its `filename` is optional and may be null.

Replacing a document's content in place produces `claude_project_document_updated` (`ClaudeProjectDocumentUpdated`). Both IDs are required here too, identifying the document whose content changed and the project containing it. The optional fields specific to this type are `inference_hooks_not_checked_reason` and `filename`.

The last stage is `claude_project_document_deleted` (`ClaudeProjectDocumentDeleted`). Its `claude_project_id` holds the tagged ID of the project that the document was deleted from, in a form such as "claude_proj_01HX...". The schema still lists a `filename` field on this type, but the field is deprecated and is no longer populated. Once the document has been deleted, its name can't be looked up either, so the deletion record identifies the document by ID and not by name.